**A link from Slack that lands on "not found"**

Every morning a routine posts a completion message in the logistics channel, with an "open the session" link. Wen, a warehouse planner, clicks it while signed in to her personal claude.ai account and gets a not-found page. She assumes the link is broken.

The cause is who owns the session. When Claude Tag, the Claude app in Slack, runs a session from a channel, that session belongs to Claude's own identity rather than to the person who asked. claude.ai shows it only to accounts in the Claude organization paired with the Slack workspace, and among those, only to people who could see the conversation in Slack. Anyone else sees not-found rather than a permission error.

Wen should sign in with her account in the paired organization. If the session came from a private channel, she should ask to be added to it.